Before writing label-based `access_policies` rules for the Claude for Office add-in, an admin needs a table of the tenant's Microsoft Purview sensitivity labels with their GUIDs. Getting it takes no app registration, since sign-in goes through Microsoft's first-party flow. After a one-time `Install-Module ExchangeOnlineManagement`, the admin signs in with `Connect-IPPSSession -UserPrincipalName` followed by the admin account, then prints the labels sorted by priority:

```powershell
Get-Label | Sort-Object Priority | Format-Table Priority, DisplayName, Name, Guid, ParentId
```

These commands are run with the Purview compliance PowerShell module.